**Async tools: labeling text that the application relays**

Async tools on the Claude Messages API keep calls open while the conversation continues, and outside text that the application relays in a `user` message can be mistaken for a pending result. Application code should state where that text came from, and it shouldn't send the text as a `user` message on its own. Claude's interpretation of relayed text, like its interpretation of tool output, is no basis for holding back a deploy, refund or payment.